**Why a freshly created session reports `idle`**

Retrieving a Claude Managed Agents session (beta) right after creating it may show `idle`, with the agent waiting for input. That is the expected starting status for a session created with no initial events. The field that was left out is called `initial_events`. A Go or C# developer will find it as `InitialEvents`, and a PHP or Java developer as `initialEvents`.